# Design note: four ways to extend Claude Code

A team that wants more from Claude Code has four mechanisms, and each answers a different need.

**Reaching outside tools: MCP.** MCP connects Claude Code to systems such as GitHub, Linear, Slack, a database or an observability stack, so that Claude can read issues and query data. An issue tracker is a common first connector. Servers are added in a `.mcp.json` file at the project root or with `claude mcp add`. Each entry names a server package plus any environment variables, usually an auth token. After a restart of Claude Code, `/mcp` confirms the connection.

**Reacting to events: hooks.** A hook is a shell script that fires before a tool runs, after a file edit or when Claude is waiting on the user. Typical jobs are linting after each edit, posting to Slack and blocking edits to protected paths. Many people begin with a Notification hook for a desktop ping when input is needed.

**Repeating a prompt: skills.** A skill is a reusable prompt in plain English with no special syntax. The file `.claude/skills/ship/SKILL.md` produces the command `/ship`, named after its folder, and the easiest way to get one is to ask Claude to write it. The legacy `.claude/commands/ship.md` still works, since commands were merged into skills. The skill form is preferred because its folder also holds supporting files.

**Working in parallel: subagents.** Subagents can search separate parts of the codebase, review a diff along separate dimensions or produce competing implementations at the same time. The main session aggregates their results.

| Need | Mechanism |
|---|---|
| Read tickets from the tracker | MCP |
| Lint after every edit | Hook |
| Reuse a release prompt | Skill |
| Compare several implementations | Subagents |